**The Daytona self-hosted sandbox demo**

The Daytona demo in the anthropics/claude-quickstarts repository lives at `managed-agents/self-hosted-sandboxes/daytona/`. It runs managed-agent sessions in Daytona sandboxes, giving each session one sandbox of its own, and a webhook is what starts them. Daytona sandboxes are full Linux containers, so the agent's default toolset works as it is. That toolset consists of `bash`, `read`, `write`, `edit`, `glob` and `grep`.